For a bike-share operator's dashboard, a developer wants a live panel showing what the rebalancing agent is doing. Dock-status requests arrive in bursts, as if a loop were issuing them, and the developer searches the event stream for that loop's code without finding any.

It is not there to find. In a Claude Managed Agents session created with async tools, the agent writes scripts that call its tools, and Anthropic's servers run those scripts. No event shows a script. What the stream does carry is the usual events for each call that runs, such as `agent.custom_tool_use` for a tool that the operator's own code implements.

The panel should therefore be built from per-call events, and the client has no script to execute. Its job is to answer each call that waits on it as the event arrives, without waiting for the session to go idle.